**`compaction` and `compact_20260112`: settings for the summary call**

`compaction` provides compaction on demand in the Claude API, and a `compact_20260112` edit provides compaction at a token threshold. Each one makes a summary call. That call takes its thinking configuration from the `thinking` field of the request it belongs to, and it stays within the request's `max_tokens`. A request that sends `{"type": "adaptive"}` therefore gets adaptive thinking for its summary call too.